`quickdesign video subtitle` in the QuickDesign CLI accepts override flags that apply on top of a style preset. Text is set with `--language`, `--font` (any Google Font name), `--font-size`, `--font-weight` (normal, bold or black), `--color` and `--highlight-color`. The outline uses `--stroke-width`, where 0 means no outline, and `--stroke-color`; the background uses `--background-color` and `--background-opacity` (0.0–1.0). Layout comes from `--position` (top, center or bottom), `--y-offset` (positive moves down) and `--words-per-line`, while `--no-animation` disables the bounce-in animation.

```bash
quickdesign video subtitle ./final.mp4 --style tiktok --font Poppins --highlight-color cyan -o ./final-custom.mp4 --wait
```